"Let's switch it on for the three of us in IT and see how it feels," proposes a systems administrator at a chain of climbing gyms. The company runs Claude Enterprise and is considering encrypting its data with its own Google Cloud KMS key.

A small pilot inside the main organization isn't possible with customer-managed encryption keys (CMEK). On Claude Enterprise, the key applies to the whole organization, and adding it turns off or changes some features for every user. Adding it also can't be undone: the key can't be removed or replaced, and Anthropic can't recover the protected data if it is deleted.

To try CMEK first, the team uses a separate organization and adds a key there. Before adding one to the main organization, an Owner or Primary Owner should know which features turn off or change.